**Getting side findings reported instead of fixed**

To have a coding agent list old bugs and slow spots in its summary while leaving them untouched, give Claude Fable 5.1 a scope-limiting instruction. Tell it that pre-existing bugs, performance concerns and behavior outside the task are follow-ups to report. One exception applies: it may change them when the requested behavior cannot work otherwise. The same instruction handles tasks that can be read several ways. Claude Fable 5.1 is told to pick the interpretation that the task's wording and the surrounding code support most directly, name that assumption in the summary, and skip building for the alternatives.